**Engineering Journal: Tagging 3,000 Product Listings From a Go Service**

**Monday.** Every listing gets the same step: Claude reads it, calls our category lookup a few times, and assigns tags. I am building this on the Messages API with the Anthropic Go SDK. The imports need the `/v2` suffix in the path:

```go
import (
    "github.com/anthropics/anthropic-sdk-go/v2"
    "github.com/anthropics/anthropic-sdk-go/v2/toolrunner"
)
```

The first gives me the `anthropic` types. The second holds the helper for building runner tools.

**Tuesday.** I had sketched my own loop for passing tool calls and results back and forth, and I dropped it. The SDK's tool runner, `BetaToolRunner`, does that loop automatically and is recommended over a manual one. It is in beta, which I noted in the design ticket. None of our lookups needs a person's approval, custom logging or conditional execution, which are the cases for a manual loop.

**Wednesday.** Finished the job as planned. A colleague mentioned that a large job repeating one step across many items could also be built on Claude Managed Agents. Two trade-offs went into the ticket. Managed Agents is in beta, and our listings would need to be uploaded as files or supplied through a mounted GitHub repository.

**Thursday.** Read up on how that version would be organised. Since the listings are separate pieces, the work fans out, and Managed Agents has dynamic workflows for that shape of job and for teams of agents. In a dynamic workflow, many agents move through the job's pieces in phases. Each of those agents uses tokens during the run, so the session needs a budget. If we try it next quarter, agreeing on that budget is part of the setup.